A junior analyst needs to learn where a number on a report comes from, and the one senior engineer who would know is on vacation. Brex's teams adopted a Claude Code best practice for this kind of search, named "Start with Discovery" in Anthropic's October 2025 article on the company. It rests on an observation by Sumeet Marwaha, Brex's Head of Data & Analytics: "Being able to find what you need is not really stored in some staff engineer's brain anymore. It's in the codebase, accessible to everyone." On Marwaha's view, finding an answer at Brex no longer depends on reaching a particular person, because the codebase holds it. The practice was among those that became standard as Claude Code, Anthropic's agentic coding solution, spread across Brex.